Dylan Field, CEO of Figma, called Claude Sonnet 4.5 "a very impressive model" for how much it can plan ahead and reason about complex codebases. In Anthropic's case study he highlighted the improved round trip between Figma Design and Figma Make: copying designs in, generating working prototypes, then bringing them into the design canvas to iterate further and compare explorations side by side. Field described the improvement with Sonnet 4.5 as "a very happy surprise."